`ZoomVideoSDK.Wrapper.dll` is the middle link of the three-part DLL chain in the Windows .NET setup described by the Zoom plugin's SDK wrappers guide (anthropics/knowledge-work-plugins). It is a C++/CLI mixed-mode assembly. The managed C# app references it, and it in turn loads the native `videosdk.dll` and that library's dependencies dynamically at runtime.